**Our security lead keeps a tiered list of secrets. Which tier do Claude Compliance API keys belong in?**

Put them alongside production database credentials. That applies to Compliance Access Keys and to Console Admin API keys alike: store them in a secrets manager, and never place them in source control or in SIEM forwarder configuration.

Two scopes explain the ranking. A Compliance Access Key holding `read:compliance_user_data` can read every chat, file, project and session transcript in every organization the key covers, including content the primary owner has never seen. One holding `delete:compliance_user_data` can permanently delete chats, files, projects and code artifacts. The storage rule covers every Compliance Access Key, whichever scopes it carries.